A cold email that starts with praise for the recipient's company signals a mass send, because everyone opens that way. The most recognizable version, according to Anthropic's small-business plugin, is "I've been following your work and I'm impressed by what you're building." Claude's instruction for such a compliment is two words: "Delete it." The rule is the third fast check in the Slop Test, a reference file of the plugin's outreach-composer skill.